**Examples and Troubleshooting in the SKILL.md template**

`## Examples` and `## Troubleshooting` are the last two parts of the template for SKILL.md, a skill's main file, that Anthropic recommends in "The Complete Guide to Building Skills for Claude". An example entry covers a common scenario as User says, Actions and Result. A troubleshooting entry names a common error message, then its Cause and Solution.

```markdown
## Examples

### Example 1: [common scenario]
User says: "Set up a new marketing campaign"

Actions:
1. Fetch existing campaigns via MCP
2. Create new campaign with provided parameters

Result: Campaign created with confirmation link

## Troubleshooting

### Error: [Common error message]
Cause: [Why it happens]
Solution: [How to fix]
```